**How to prepare a fallback credit retry on Amazon Bedrock or Google Cloud**

Fallback credit is a Claude Platform feature in which a refusal returns a token that a retry on a fallback model redeems for credit on the first model's cache reads. These steps cover the cloud platforms.

1. **Confirm the platform.** The feature is beta on Amazon Bedrock, including bedrock-runtime, and on Claude Models on Google Cloud, whether Anthropic managed or Google managed. The Claude API, Claude Platform on AWS and Microsoft Foundry offer it in beta too. Enable it with `fallback-credit-2026-07-01`.

2. **Confirm the model.** The supported list is `claude-sonnet-5-5`, `claude-sonnet-5-6`, `claude-opus-5`, `claude-opus-5-5`, `claude-opus-5-6`, `claude-fable-5`, `claude-fable-5-1`, `claude-fable-5-2`, `claude-mythos-5-1` and `claude-mythos-5-2`.

3. **Retry as the same caller.** On Amazon Bedrock and on Google managed Claude Models on Google Cloud, workspaces don't exist, and the token belongs to your caller identity instead.

4. **Pick a permitted fallback model.** The retry's model has to be permitted for that particular refusal. If it isn't, the API returns ``fallback_credit_token: is not valid for model `{model}` ``. Choose a permitted one or send no token.

5. **Leave out `fallbacks`.** Setting it on a retry that carries a token yields ``fallback_credit_token: cannot be combined with `fallbacks` ``. Remove the field.

6. **Drop settings that the fallback model rejects.** The message `fallback_credit_token: {fields} must be omitted from the retry to redeem the token` lists settings from the refused request that the new model doesn't accept. Take them out and resend, reusing the token.